Pattern length and match count are capped for `glob` and `grep` in the Cloudflare Worker sandbox demo of anthropics/claude-quickstarts, because each of these tools builds a `RegExp` out of model-written text. The two belong to a set of six tools defined with `betaZodTool` over the in-isolate fake filesystem, in a form that `client.beta.messages.toolRunner` also accepts. All six definitions are found in `src/tools.ts`.